A legal operations specialist at a logistics company is writing a cheat sheet for the lawyers on his team. One line is still blank: what can they type after the command that writes a letter asserting a claim against a counterparty?

That command is `/demand-draft`, from the litigation-legal plugin in the anthropics/claude-for-legal repository on GitHub. Its skill file gives this argument hint:

```
argument-hint: "[slug] [--skip-gate] [--version=N]"
```

The command therefore takes three arguments: a `[slug]`, the `--skip-gate` flag and the `--version=N` option. The slug is the name that identifies the demand's folder, `demand-letters/[slug]/`, where the skill looks for the completed `intake.md` and where it later writes the draft letter and the post-send checklist.